Owen, a bookkeeper, allowed his invoice reminder app to send notifications last week. Today he changed a column heading, and Claude asked for the permission again. He wonders whether something broke, since he made the edit himself.

This is how "Install as app" works. The beta feature turns a Claude artifact into a Mac or Windows app, and a permission granted to such an app only covers its current version. Claude therefore asks again after every update, even the user's own edits. Owen's small change produced a new version, so the earlier approval no longer applied.

One case falls outside this check. If part of an app comes from another website, that part can change without Claude asking again. Should Owen's app include something from an outside site, a change made there can reach him with no new permission prompt.